**Release status of the Anthropic SDK for Rust**

The Anthropic SDK for Rust, published as the `anthropic` crate, is in public beta. That status marks it as pre-release software. Anthropic is still developing the library, and breaking changes may arrive along the way, meaning changes that require you to update your own code. A Rust application that calls the Claude API through this crate should not treat its current interface as final.